**Apart from a cache miss, can rewriting conversation history in my own code hurt anything?**

*I've shortened earlier turns client-side for ages and figured the cache was the only casualty.*

There's a second effect, and it depends on the model. Any edit to a Claude conversation breaks the prompt cache from the edit point. On models that run the preserved-thinking check, a client-side edit or prune of earlier turns also invalidates the thinking that came later in the conversation. For that reason, client-side pruning must be gated on whether the model you're calling runs that check, so confirm this before you enable pruning. Server-side context editing and compaction are the other options for trimming a long loop, though those edits break the cache from that point as well.